**On Claude Pro. Want to link my work Outlook. Anything an admin has to do?**

Nothing in Claude, but something in Microsoft. Free, Pro, Max, and Ultra plans skip the Claude-side setup for the Microsoft 365 connector entirely, so no one has to add it for an organization. The Microsoft-side approval still applies on every plan, though: a Global Administrator in Microsoft Entra must approve the connector for your company's tenant, which is the organization as registered in Entra. You also need an active Microsoft 365 account inside that same tenant. If your company's Global Administrator hasn't approved the connector yet, ask them to do so.